# Troubleshooting: members can't use a Claude for Government connector

A connector delivers a Model Context Protocol (MCP) server, which publishes tools Claude can call, to members' Claude products. When a tenant administrator or organization owner has added one and members report that it is missing or won't connect, check these causes.

### The server can't be reached from members' devices

Claude Desktop opens the connection to the MCP server directly from each member's device. The server therefore has to be reachable from those devices, and so does its sign-in provider if the server uses OAuth. Anthropic does not need to be asked to allow either address, so look at what the members' devices can reach.

### The Server URL is not the endpoint itself

Open the connector's details and read the **Server URL**. It should be the address of the MCP endpoint, beginning with `https://`. An address that redirects to the server is the wrong value; use the one the server answers on.

### OAuth sign-in depends on a client secret

Find out whether the server's sign-in provider requires a client secret. **OAuth (members sign in)** and **OAuth (pre-registered app)** both work without a stored secret, so a provider that demands one leaves members unable to connect to that server. Switching between the two OAuth options does not change this.

### Some members of a group have the connector and others don't

This can be expected behavior. Only one group's settings apply to any person, and connectors count as settings. Someone who belongs to several directory groups may be receiving a different group's settings, in which case a connector added for this group does not reach them.